**Claude's wording next to the document's wording**

"Points have an expiration period of 12 months from the date they are earned." is a restatement, while "Points expire 12 months after they are earned." is the sentence that actually appears in PetWorld's loyalty article. Both came back together in the Claude Cookbook citations notebook, which uses `claude-sonnet-5-5`. With citations enabled in the Claude API, a reader gets the claim in Claude's words and can check it against the untouched passage from the document. The restatement is the response block's `text` value, and the original sentence is the citation's `cited_text` value.